An IT administrator at a logistics company keeps an inventory of every integration staff use with AI assistants, and he records the exact names of the actions each one exposes. A colleague in customer service has asked to connect the company's help desk.

The Zoho Desk MCP connector on the Claude marketplace, which lets AI assistants access and manage customer support data in natural language, provides four tools. Its marketplace listing names them as follows:

```
ZohoMCP_executeTool
ZohoMCP_getFeatures
ZohoMCP_getSchema
ZohoMCP_listTools
```

All four share the `ZohoMCP_` prefix. He copies these names into his inventory under Zoho Desk, noting that the listing shows exactly four tools for this connector.